**SignWell MCP server: which document tools?**

Six tools in the SignWell Model Context Protocol (MCP) server, a plugin in the Claude marketplace on claude.com for SignWell's e-signature workflows, carry the `document_` prefix:

- `document_create`
- `document_list`
- `document_get`
- `document_send_draft`
- `document_send_reminder`
- `document_completed_pdf`

These six are part of the server's 14 listed tools, alongside six template tools and two file tools. One more tool has "document" in its name, `template_create_document`, but its prefix places it with the template tools. The document group has no tool named for updating or deleting, whereas the template group includes both `template_update` and `template_delete`.